Two engineers on a platform team disagree about what a protocol message has to look like. One is quoting a blog post, the other a sample project, and they need a final word before shipping their own implementation of the Model Context Protocol (MCP), the open protocol that connects LLM applications with external data and tools.

The place to settle it is the MCP specification, version 2026-07-28, which defines the authoritative protocol requirements. That specification is based on a TypeScript schema, found at `schema/2026-07-28/schema.ts` in the `modelcontextprotocol/specification` repository on GitHub. The engineers can check the requirement in the specification text and compare their message shapes against that schema. For implementation guides and examples, as opposed to the binding requirements, modelcontextprotocol.io is the site to visit.